Headcount at a translation bureau swings with the seasons, and the developer of its glossary-checking tool wants to predict the Claude API credit from the bureau's Claude Team plan. The plan has four Premium seats ($100 USD each) and three Standard seats ($20 USD each), which pool to $460 USD a month.

Adding one Premium seat today leaves the current credit alone, because added seats count from the next billing month's credit. The seats would then total $560 USD, but the pool stays capped at $500 USD, so $500 USD arrives. Removals follow a different clock: a removed seat stays on the plan until it renews, and the credit might be lower after that. Each monthly credit is based on the seats on the plan at the start of that billing month.